Kenji tests a coding agent on Managed Agents. While it is busy refactoring, he sends a follow-up: "Also rename the config file." The trace then shows two blocks of agent work where he expected one, and his average-duration chart dips.

This is how the Claude API divides turns in OpenTelemetry. A turn is the agent's work on a session thread for one trigger, recorded as an `anthropic.session.turn` span. If the agent reads a new message during a turn, that turn ends and another one starts, so Kenji's follow-up produced a second span.

Threads that use async tools are the exception. On such a thread, the new message joins the current turn instead, and the same follow-up would leave a single span. When Kenji compares turn counts or durations across agents, he should check which threads use async tools.